**Q: Doesn't Claude already handle prompt injection? Do I need to think about it when adding a remote MCP server?**

Claude does have built-in protections, but you should still be aware of prompt injection risks before you add a remote Model Context Protocol (MCP) server by URL as a custom connector. The stakes come from what such a server provides: it's an unverified service whose tools can read data from applications, create, modify, or delete data, and take actions on your behalf. Pair the built-in protections with your own care. Connect only to servers from trusted organizations, review the permission scopes requested during authentication, and monitor Claude's actions for unintended effects while you use the connector.